**Advice column: my coding agent needs its last few steps intact**

*I run a tool-using agent on the Claude API. Sessions get long, and I want to compact them, but the agent should still see its latest file edits exactly as they happened. How much should I keep, and where do I split?*

Keep-tail compaction (beta, header `compact-2026-09-04`) fits this case. You send only the older messages to be summarized, and the recent ones follow the returned compaction block at full fidelity.

On the amount: every turn you keep returns to Claude at its full length. Keeping many steps preserves more exact detail and frees less room, so keep what the agent needs verbatim and let the summary cover the rest.

On the split: look for a point where no tool call is open. A call and its result must land together, either both in the summarized part or both in the kept part. Suppose the agent asked to read a file and the result is the next message. Cutting between those two would leave your compaction request ending in an `assistant` turn whose tool call has no result, and the API rejects that request. Move the cut earlier or later.

On what to resend: do not trim or tidy the kept turns. Send them exactly as your history stores them, thinking blocks included. The next request reads, in order, compaction block, kept turns, new `user` message.

If you send thinking blocks back on a model with preserved thinking, that thinking stays valid only under certain conditions, one of which limits where the cut may fall. A cut between a reply and the next `user` message satisfies that condition.